**Unlinking takes effect with a short delay**

Unlinking a Linked billing customer, in the Claude Platform OAuth beta, ends the connection through which requests bill them, and the effect isn't immediate. New requests that bill the customer typically stop within about 10 seconds. That timing holds whether your organization or the customer did the unlinking. Work already underway isn't cut off: running requests complete, and the customer is billed for them.